Some calls in a Claude refusal-recovery flow have a credit token and some don't: the original request has none yet, and the last-resort resend gives it up. Separate code paths aren't needed in Python, since only the model, messages and token vary between calls. With fallback credit (beta), every call can use the form below, where the expression `token or anthropic.omit` drops the parameter whenever no token exists.

```python
client.beta.messages.create(
    model=model,
    max_tokens=1024,
    cache_control={"type": "ephemeral"},
    messages=messages,
    fallback_credit_token=token or anthropic.omit,
    betas=["fallback-credit-2026-07-01"],
)
```